**What the K-12 rubrics check in math, science and social studies**

Sourcing and argumentation are the focus when a social studies output is scored under the rubrics in Anthropic's k12-teacher-skills repository. A science output faces different requirements, namely inquiry, writing and quantitative reasoning, while a math output is measured on full standards coverage and student discourse. The rubrics split by subject in this way as part of a Pedagogy (P) commitment that the evals README titles discipline-specific instructional models.